A page must be canonical and must still fall inside its review SLA (service-level agreement) before one MCP server for Claude Code will cite it, as the server's marketplace listing tells it. Pages that are not canonical, or that sit outside their review SLA, are left out of its citations under that description. The MCP server belongs to Docsworth, a Claude marketplace plugin that also includes skills for runbooks.